One request is enough to both open a Claude Managed Agents session (beta) and set its agent working toward an outcome, a described end result with a rubric. Instead of creating the session and then sending `user.define_outcome` separately, a developer places a single such event in the create request itself. C# and Go code puts it in `InitialEvents`, Java and PHP code in `initialEvents`, and the parameter is otherwise named `initial_events`.